**Q: I'm nervous about my first client interview. Does the legal-clinic plugin let me rehearse one?**

The first practice exercise in the ramp skill of Anthropic's legal-clinic plugin (anthropics/claude-for-legal) is a rehearsal of that kind: low stakes, a fake client, and the real tools. You run `/client-intake` and interview Claude, which plays a made-up client in a hypothetical suited to your clinic's practice area. The skill's housing-clinic example is Maria, who got a 3-day notice to quit, is two months behind on rent, and has had a broken heater since November. You then examine the case summary to see which issues it spotted and whether it caught the habitability defense. The debrief covers what the intake caught, what you should have probed deeper on, and what gets flagged for the professor.